Kofi tests prompts for a solar-panel quoting tool against Claude Models on Google Cloud (Anthropic managed), and he is tired of retyping two long identifiers on every `ant` CLI command. The identifiers are the project ID and the workspace ID, and each one has an environment-variable form as well as a flag form:

- The project ID goes in `--google-cloud-project` or `ANTHROPIC_GOOGLE_CLOUD_PROJECT`.
- The workspace ID goes in `--google-cloud-workspace-id` or `ANTHROPIC_GOOGLE_CLOUD_WORKSPACE_ID`.

Exporting the variables in his shell lets him drop both flags:

```bash
export ANTHROPIC_GOOGLE_CLOUD_PROJECT=YOUR_PROJECT_ID
export ANTHROPIC_GOOGLE_CLOUD_WORKSPACE_ID=YOUR_WORKSPACE_ID
ant auth status
```

The `Google Cloud` row should be marked `(active)`. These IDs aren't credentials. Authentication comes from Google Application Default Credentials, and an API key, authentication token, configuration profile, or Anthropic federation variable can still take precedence over the Google Cloud settings.